**Q: Signing in from the Claude add-in in Office bounced my browser to `pivot.claude.ai`. Doesn't that mean Anthropic's servers get my access token?**

A: It doesn't. In three flows of Claude's Office add-ins, the identity provider redirects the browser to a page on `pivot.claude.ai`: Google sign-in for Vertex AI, MCP connector authorization, and Microsoft admin consent. In none of them do access tokens for your cloud provider, connector or mailbox pass through Anthropic's servers.

For Google sign-in and MCP connectors, the redirect carries a one-time authorization code and a `state` value, and the code can't be redeemed without a secret that only the add-in on your machine holds. The admin-consent redirect carries only the consent outcome. Signing in to the add-ins with a Claude account involves no redirect at all.